No official determination or approval from the FDA or an IRB comes with the generated protocol, and regulatory or clinical success is not guaranteed by it. Nor does the document count as medical, legal or regulatory advice. What the user receives is a preliminary clinical study protocol, built on NIH/FDA guidelines and similar trials. These limits are stated in the disclaimer of the clinical-trial-protocol-skill, the protocol-generation skill for medical devices and drugs in the anthropics/life-sciences GitHub repository.